**Need the exact model IDs that work with progress updates, for an allowlist in our config.**

Nine models support progress updates, the short notes that Claude writes between tool calls:

* **Fable:** `claude-fable-5-2`, `claude-fable-5-1`, `claude-fable-5`
* **Mythos:** `claude-mythos-5-2`, `claude-mythos-5-1`
* **Opus:** `claude-opus-5-6`, `claude-opus-5-5`
* **Sonnet:** `claude-sonnet-5-6`, `claude-sonnet-5-5`

Fable has three entries, and each of the other families has two. Picking a listed model doesn't show the notes by itself, because their thinking blocks are empty by default. The feature is in beta on Claude Platform: a Messages API request also has to set `thinking.display` to `"updates"` and send the `thinking-display-updates-2026-08-18` beta. Managed Agents has no such display setting.